**Q: Am I right that the `k12-lesson-plan-creation` skill doesn't color-code each lesson phase in its Word documents?**

Yes. On the Word path, where the skill (anthropics/k12-teacher-skills) renders `lesson.json` into Word files, the documents use minimal color so that they print cleanly in black-and-white. The skill's instruction is not to set per-section or per-phase colors.

Styling comes from the `theme` fields instead, which are `primary`, `title_size` and `body_size`. These fields apply to every document, including the lesson plan, the observation template and any student materials.